Few properties, no activity and a null `sparkSummary` mean sparse data, and then Claude leaves the call prep template unfilled: it presents what came back plus any web findings, names the gaps and states what it could look up next. Pricing, trial terms, proposals, competitor comparisons and objections are never made up when no tool call returned them. With real data, the prep can include Meeting Context, a 4–6 bullet Company Snapshot, Attendee Profiles of 3–4 bullets each, the top 3 Signal Highlights, Talking Points, Likely Topics / Objections and a Recommended Call Outcome. The Common Room plugin's call-prep skill sets this format.